The advisor's `model` setting in Claude Managed Agents is a second model name, separate from the agent's own. When an agent that has an advisor is moved to Claude Fable 5.2, this setting must change at the same time to `claude-fable-5-2` or `claude-mythos-5-2`. The reason is a pairing rule: a Claude Fable 5.2 executor (the model that the advisor advises) needs Claude Fable 5.2 or Claude Mythos 5.2 as its advisor.